Neither of the two common Go approaches to tool use on the Claude API covers every kind of tool. The SDK's beta tool runner lacks support for one kind, and the standard manual loop isn't the model to copy for it. That kind is async tools, which need a manual loop written according to the async-tools pattern.